**Decision guide: which credential or role fits each linked-customer task**

Managing linked customers in Claude Platform OAuth involves several kinds of access, and the right one depends on the task. A linked customer is one whose Claude organization is tied to a user profile in your organization.

**Checking a customer's status, or using the unlink endpoint.** Authenticate as your app's operator service account. Its access token comes from Workload Identity Federation, through a federation rule that has the default scope, `workspace:developer`.

**Unlinking through `auth.claude.com`.** This route takes your app's client authentication. One form is a client assertion, which is a JWT for your app's **Expected audience**. It can be read from a file named by the `CLIENT_ASSERTION_FILE` environment variable.

**Reading usage from your back end.** Use an Admin API credential.

**Seeing status or unlinking on the Console's User profiles page.** The condition here is a role. The page marks each profile **Linked** (active connection), **Unlinked** (connection ended) or **Not linked** (never linked), and it shows those labels and **Unlink** only to members with the Admin role.

| Task | What it needs |
| --- | --- |
| Status check, unlink endpoint | Operator service account token |
| Unlink at `auth.claude.com` | App's client authentication |
| Usage from a back end | Admin API credential |
| Statuses and **Unlink** on the User profiles page | Admin role |

Claude Platform OAuth is a Beta Service, so the endpoints, parameters and behavior behind these choices can change while the beta lasts. As prerelease software, it might not suit production use.